**The `evaluated_permission` field on tool-use events**

`evaluated_permission` appears on two Claude Managed Agents events in the same form: `agent.tool_use`, for built-in tools of `agent_toolset_20260401`, and `agent.mcp_tool_use`, for MCP tools. Its value is `allow`, `ask` or `deny`. These events usually include a second field, `evaluation`, alongside it. Since `evaluation` is usual rather than guaranteed, parsing code should handle an event on which it is missing.